**Q: My understanding is that the D&B Hoovers connector for Claude is just a directory of companies and contact names, with nothing on timing. Is that fair?**

No, that undersells what its Claude marketplace listing describes. Company and contact intelligence is one part of it, but the listing says the D&B Hoovers connector combines that data with five other inputs: buyer intent, website activity, trigger events, news and contextual business insights. The stated purpose of the combination covers timing directly. In the listing's words, Claude with D&B Hoovers data can help users understand "who to engage, when to engage, and why now." Only the first of those three questions is about names; the other two concern the moment and the reason for reaching out.